**Routing local sessions by product**

A handler that sorts Claude Enterprise local sessions (those on users' machines) from the Compliance API meets `cowork`, `claude_code`, `claude_science`, and `claude_in_chrome` (the extension's built-in chat). Claude for Microsoft 365 appears as `office_agents/excel`, `office_agents/powerpoint`, `office_agents/word`, or `office_agents/outlook`. The Google add-ins appear as `office_agents/google_docs`, `office_agents/google_sheets`, or `office_agents/google_slides`. Bare `office_agents` and `null` (product not recorded) also occur. New surfaces ship, so unknown values should pass through and unexpected fields should be ignored. The field being read is `product_surface`.